Grant writers at a wildlife charity use a Node.js tool that streams long proposals from Claude. The developer told the client to tolerate 15 quiet minutes on a stream and assumed the job was done.

Only half of it is. `streamIdleTimeout` in the Anthropic TypeScript SDK sets how long a started stream may go without data (5 minutes by default). Underneath, Node.js `fetch` enforces a 5-minute limit of its own, and changing the SDK option leaves it where it was. That second limit is raised by passing an `Agent` from `undici` version 7 as the `dispatcher` in `fetchOptions`, with a matching `bodyTimeout`:

```typescript
import { Agent } from "undici"; // version 7

const client = new Anthropic({
  streamIdleTimeout: 15 * 60 * 1000,
  fetchOptions: { dispatcher: new Agent({ bodyTimeout: 15 * 60 * 1000 }) }
});
```

With this client on Node.js, both limits stand at 15 minutes.